**The organization-wide connector tool policy in Claude Enterprise**

The organization-wide tool policy is the ceiling over what custom roles can grant for connector tools in Claude Enterprise. A tool blocked in the policy is blocked for everyone regardless of role grants, so it doesn't need blocking in each role. A tool the policy sets to "Needs approval" can be granted by a role, but the stricter setting wins and members see it capped at "Needs approval." To let members set "Always allow," raise the policy to "Always allow" first.